# Worked example: cutting the cost of a ticket-triage agent on the Claude API

A team runs an agent that reads support tickets and assigns each one a queue. Spend is rising, and the first proposal is to switch to the model with the lowest per-token price.

**Step 1: fix the bar.** The team runs its eval on the current configuration and sets the required pass rate from those baseline runs. That rate becomes the constraint, and cost becomes the thing to minimize. They log cost per completed ticket, because a cheaper model that takes more turns or retries can cost more end to end.

**Step 2: find where the tokens go.** In Claude Code they run:

```
/claude-api cost-optimize
```

The `/claude-api` skill carries current Claude API documentation and can wire cost levers into code. Its `cost-optimize` command profiles where spend goes and proposes levers one change at a time.

**Step 3: split the traffic.** Tickets from live chat stay synchronous, since a waiting user cannot absorb the 24-hour window of the Batch API, the asynchronous queue for independent requests. An overnight backlog is a candidate if its inputs can be fetched up front. The team reruns the eval on the batched version, because flattening a tool loop can change how the model reasons. In the Claude Cookbook cost-optimization guide (August 2026), batching Sonnet at medium effort cost roughly half as much as the interactive loop but scored 9/10 rather than 10/10.

**Step 4: trade capability last.** Suppose thinking and tool calls now dominate the bill and the eval has headroom. The team lowers effort by one notch and reruns the eval. Only after that do they drop a model tier and sweep effort again, checking the pass rate at each step.